`--allow-tools` is the `claude plugin eval` option that lets Claude Code plugin eval cases use `Bash`, `Write`, `Edit`, `WebFetch`, or `WebSearch`. A grant covers every case in the run.

```bash
claude plugin eval . --allow-tools Write Edit "Bash(npm test *)"
```

This command grants `Write`, `Edit`, and shell commands that start with `npm test`. Any `Bash` grant also needs a working OS-level sandbox on the machine. Plugin evals require v2.1.269 or later.